**Claude's enterprise capabilities in the Claude 3 era**

Claude's key enterprise capabilities, as listed in the evaluation set of the Claude Cookbook's Retrieval Augmented Generation guide (July 2, 2024), numbered four. They were a 200K token context window, tool use for integrating with specialized applications, multimodal input, and enterprise-grade security and data handling for sensitive information. The list was written during the Claude 3 era and describes Claude as of that date.